The organizer of a weekend problem circle worries that sending one question to many solvers will produce many copies of the same idea. The math-olympiad skill, in Anthropic's anthropics/claude-plugins-official repository, varies the starting angle across its solver agents, filling one into the `ANGLE:` line of each prompt. The listed angles are: work out small cases, testing past n=3; look for an invariant or monovariant; consider the extremal case; try induction; look for symmetries; work backwards; drop a condition to see where the claim becomes trivially false; and generalize. The skill ties the last one to the inventor's paradox, where more structure is sometimes easier. More detail on these starting angles is in the skill's file `references/solver_heuristics.md`.